Only the first turn of a spreadsheet-formula helper carries a cache marker, placed at the very end of the user's opening question. The developer sees some cache reuse on later turns and concludes that the whole growing chat is covered.

On a message thread (the Messages API beta behind the `message-threads-2026-08-12` header, where follow-ups send only new messages), a `cache_control` breakpoint on the last block of a request's `messages` writes the cache on that request. A follow-up with no breakpoint might still read part of the conversation from the cache, which explains the partial reuse. Caching each new turn, however, takes a breakpoint on every request.

The developer can mark the last block of each continue request by hand, or send a top-level `cache_control` such as `{"type": "ephemeral"}` with the same value on every request of the thread, starting with the create request.